A growth marketer asks Claude for a coffee company's ads. The search under the name she typed finds nothing, she agrees to add the brand, and the add comes back with an error. Claude is working with the QuickDesign skill and the QuickDesign CLI (`@quickdesign/cli`), whose Spy Brands library holds competitor ads.

The error is a 409 from `quickdesign spy add`. QuickDesign's backend checks for duplicates by `facebook_page_id`, and a 409 means that Facebook page is already indexed, for example under a different name or spelling than the one she searched. The response carries the existing `brandId`, which the CLI shows in stderr.

The QuickDesign skill tells Claude not to force-add the brand in this case. Claude should switch straight to the existing `brandId` and use it, without going back to the marketer with another question.